**Worked example: from one brief to a weekly routine in Claude Cowork**

Dana, a sales rep, wants a one-page brief for each prospect that shows what changed at the account and where her product fits. This is the account research use case in Claude Cowork, which draws on CRM history, public signals and notes.

She begins with connectors, one per tool that Claude should work with directly: Salesforce and Google Drive. What Claude may access is hers to control. Apollo is optional, but she adds it because she wants briefs that open with who is in the room, and Apollo supplies firmographics, contacts and recent signals.

Her first brief comes from `/account-research`, a skill in the Sales plugin. After giving feedback on section order and openers, she makes the changes stick:

```
Make what we've done in this task so far into a skill, or edit the /account-research skill with my feedback.
```

Next she wants briefs waiting before she opens an account. She could open Scheduled in the sidebar, but she asks Claude instead:

```
Set up a scheduled task for every Monday at 7am: run /account-research on the next five accounts in my target list and write each brief to the matching folder under Accounts.
```

A task named "Weekly account briefs" is now active for every Monday at 7:00 AM.

Finally, Dana shares the customized skill with her teammates. Because it holds her ICP (ideal customer profile), section order and opener style, each rep researches accounts the same way, and their manager sees the same kind of brief from everyone.